# Worked example: evaluating a plugin in one Claude Code session

A developer on Claude Code 2.1.133 receives a link to a plugin archive and wants to try it.

**Load it.** The flag `--plugin-url <url>`, added in 2.1.129 (May 6, 2026), fetches a plugin `.zip` archive from a URL for the current session:

```bash
claude --plugin-url https://example.com/review-kit.zip
```

With a local copy, `--plugin-dir` serves instead. It accepted `.zip` archives alongside directories from 2.1.128 (May 4, 2026):

```bash
claude --plugin-dir ./review-kit.zip
```

**Check the MCP servers.** The developer runs `/mcp`. Version 2.1.128 added a tool count for connected servers and a flag on any server that connected with 0 tools, so an empty server is visible at once.

**Decide how visible skills should be.** The `skillOverrides` setting, made to work in 2.1.129, offers three values. `user-invocable-only` hides a skill from the model while leaving it in `/`, which suits a skill the developer wants to start by hand. `off` hides it from both the model and `/`. `name-only` collapses its description.

**Record the effort level.** To note the conditions of the trial, the developer uses a hook command that logs the active effort:

```bash
echo "effort=$CLAUDE_EFFORT" >> trial.log
```

This relies on 2.1.133 (May 7, 2026), which gave hooks the effort level through `$CLAUDE_EFFORT` and through the JSON input field `effort.level`. The same line works when run through the Bash tool, because that release let Bash commands read `$CLAUDE_EFFORT` too.